Error handling that checks only for `organization_type_not_supported` does not cover every failure of a request for members' effective spend limits. Every method of the Claude API can return the general HTTP errors, and this applies equally to List Effective Spend Limits at `GET /v1/organizations/spend_limits/effective`. That endpoint, which is limited to Claude Enterprise organizations and unavailable to Claude Console ones, adds its HTTP 400 code on top of those general errors.